Amara manages a team of catalog copywriters who use Claude Enterprise for short product blurbs. The model they start on is fine, but she suspects it is doing more work per reply than a two-line blurb needs, and spending tokens to match.

The setting she is after is effort: how much work the model puts into a response. Higher effort costs more tokens. In Claude Enterprise, a default effort level can be set alongside a default model, either for the whole organization or for a role.

Amara asks her administrator to set a lower default effort level next to the default model on the copywriters' custom role, leaving other teams alone. The administrator can also use a setting, in beta, that starts every new conversation on those defaults.